A travel-booking team has spent a month testing an itinerary planner, starting hundreds of throwaway runs with made-up trips. One developer assumes the conversation records from those runs disappear by themselves once each run finishes, so she has scheduled no cleanup.

The planner is built on Claude Managed Agents, in beta under the header `managed-agents-2026-04-01`. Each run is a session, started by referencing the ID of a saved agent configuration. Sessions are stateful resources, and a session's transcript persists until you delete it. The records from all those test trips remain unless someone on the team has deleted them.

To clear out the test data, she has to add deletion as an explicit step in the test routine. Archiving the planner's agent is a different operation: it makes the agent read-only and stops new sessions from referencing it, while existing sessions continue to run.